**How to try the single agent loop kit with Claude**

Anthropic's single agent loop kit (GitHub repository anthropics/single-agent-loop-kit) includes a Claude Code skill in `skill/`, a reference loop, four scripts and an example that can be run. The example, `examples/support-desk`, is a small support agent with a router and six subagents, built so that each subagent has a known right answer. The steps below follow the kit's `CLAUDE.md`, which holds Claude's instructions for the repository.

1. Use `README.md` to find your way around, since it holds the repository map.
2. Work from `examples/support-desk/RUNBOOK.md`. This is the file Claude is told to follow when a person wants to try the kit.
3. Keep three paths closed during the audit, the stage that is supposed to reach its verdicts from the code and traces. Claude is told not to open them then, because they give those verdicts away:

```
examples/support-desk/ANSWER-KEY.md
examples/support-desk/single_loop/
examples/support-desk/example-run/
```

4. To check the plumbing without a real model, run the example offline with this setting:

```
KIT_MODEL=fake
```

Disregard the scores from such a run. They mean nothing.

5. Expect a question before any live run. Every call to a real model spends money, so Claude is instructed to tell you how big the run is and to wait for your yes before it begins.